Three rounds into an automated run, a high school computer science teacher named Graciela notices a mistake in her own instructions. She asked Claude to build a grading script for the wrong assignment, and the same wrong prompt is being sent again on every pass. Waiting for the run to finish makes no sense.

She is using Ralph Loop, the plugin that re-feeds one prompt to Claude in a loop. Left alone, the loop continues until Claude outputs the completion promise (the text that signals the task is finished) or until the iteration limit is reached. The plugin also provides a command to stop it by hand:

```
/cancel-ralph
```

A running session can be cancelled with this command at any time. Graciela can enter it now, correct the assignment in her prompt, and start a new session with `/ralph-loop`.